An alert that fires when `current_value` equals "Off" is fragile in Security posture results from Claude Platform's Compliance API. That field and `desired_state` are English display text, and the wording is free to change. The sturdier route reads the value from the same organization's effective settings, found through the control's `setting_name`. Three cases need handling: a `null` name because the control reads no such entry, a name with no match, and two controls sharing one name.